Agent Approval Check, a GitHub Action in anthropics/claude-code-action, takes these main inputs. `required_approvals` sets the number of distinct human approvals and defaults to `2`. `agent_emails` lists committer emails that mark a commit agent-authored, with the default `noreply@anthropic.com`. `agent_logins` lists logins treated as agents, whether as PR author or approving reviewer, and defaults to `claude[bot],claude-code[bot]`. `excluded_approvers` names logins whose approvals never count and is empty by default. `github_token` defaults to `${{ github.token }}` and needs `statuses:write` and `pull-requests:write`.